`calculate-etsy-fees` is a skill in Product Pricing for Etsy, a plugin listed in the Claude marketplace. It calculates all Etsy fees and the profit for an order, by country. The fees it covers are listing, transaction, payment processing, regulatory and Offsite Ads fees. Its description says to use it when a seller asks what Etsy takes or how much they keep.